Many API errors have nothing to do with threads and include no thread code, and those should reach the caller unchanged. Python code for message threads, the Messages API beta that briefly stores a Claude conversation, catches `anthropic.APIStatusError` and digs defensively: an empty dict stands in for a non-dict `e.body` and for an absent `error` or `details` key. The lookup then returns `None`, and the handler raises the error again. The field being sought is `error.details.error_code`.

```python
body = e.body if isinstance(e.body, dict) else {}
code = ((body.get("error") or {}).get("details") or {}).get("error_code")
```